**Q: Besides feeding a throttle, what's the Claude Rate Limits API good for on an ops team?**

Two monitoring jobs fit it well. The first is a headroom review, headroom being the gap between what you have used and what you are allowed. The Rate Limits API supplies the configured limits, the Usage and Cost Analytics API supplies past usage, and comparing the two shows how much room is left.

The second is a workspace audit. An override is a limit stored on a workspace itself, as opposed to one inherited from the organization. Read each workspace's overrides through the Rate Limits API and check that they match what your provisioning automation expects to find there.

The Rate Limits API is part of Claude Platform's Admin API, so both jobs need Admin API credentials.